On Monday morning, a support engineer called Adaeze gets a ticket from a sales manager: the team's Zoom chat app has stopped posting for him, though it still works for his colleagues. The app's routine for renewing his credentials fails on every attempt.

One pitfall in the Team Chat API token management example fits this case. The example belongs to the partner-built Zoom plugin in Anthropic's knowledge-work-plugins GitHub repository, and it warns that refresh tokens can expire or be revoked. A refresh token is the `refresh_token` value that the app stores per user, next to `access_token` and `expires_at`, in order to renew access. The example names two situations: the user removes the app, or an admin blocks the app.

Adaeze now has specific things to check. She asks whether the manager removed the app and whether an admin blocked it, and she considers that his refresh token may have expired.